A software architect is adding AI features to a reporting product. His customers keep their records in a cloud data platform, and he must decide whether to move the data to the model or run the model where the data already is.

ThoughtSpot, which makes an agentic analytics platform, took the second route. According to Anthropic's September 23, 2026 article, ThoughtSpot powers its AI features with Snowflake's inference API, the interface it calls to run models. Through it, ThoughtSpot runs models like Claude directly against customers' data inside Snowflake. This keeps four things inside one ecosystem: the data, the business context, the access controls and the AI. An architect whose customers are on Snowflake can look to ThoughtSpot as an example of running Claude in the same place as the customer data.